A reader following Claude's reply as it streams feels the pause before the first text or tool call, which comes after any thinking. That experience is what time to first output (TTFT) captures, making it the best fit for such an app. Without streaming, the first-output figure carries little meaning until the app starts to stream. The other metric on offer, time to last token (TTLT), measures the wait for the full task to finish.